A bakery's order-intake bot runs fine on the Claude API, paid for by the monthly credits from its developer's Claude Max plan. When she starts a Claude Code session against the same Claude Console organization to refactor the bot, she gets this instead:

```text
Credit balance too low · Add funds: https://platform.claude.com/spending/billing
```

Claude Code shows that line when an organization holds only the API credits included with a Max, Ultra, or Team plan and sends a request those credits don't cover. They pay for the Claude API, Claude Managed Agents, the Claude Agent SDK, and the Console playground, but not Claude Code. Her remaining promotional balance is therefore unusable for the session. The message points to the Billing page, where she can add funds.